GKE with Workload Identity yields the same kind of Google-signed identity token that Cloud Run and Compute Engine (GCE) workloads receive, provided the Kubernetes service account is bound to a Google service account. Three things carry over unchanged: the `https://accounts.google.com` issuer, the `email` claim, and the URL used to fetch the token from the metadata server. As a result, Anthropic-side setup for Claude API Workload Identity Federation (WIF) is the same for Google Kubernetes Engine (GKE) as for those platforms.